**`environments.create` in Python, key in the Console**

`client.beta.environments.create` with a `self_hosted` config produces a Claude Managed Agents self-hosted environment (beta) from the Python SDK:

```python
import anthropic

client = anthropic.Anthropic()

environment = client.beta.environments.create(
    name="self-hosted", config={"type": "self_hosted"}
)
print(environment.id)
```

The Claude Console equivalent is at `platform.claude.com/environments`: click **Create environment**, then select **Self-hosted** under **Hosting**. Neither route ends there. The environment key, which authenticates your worker to the queue, can be generated only in the Console: open the environment and click **Generate environment key**.